Priya runs a four-person sales team at a software company that sells to other businesses. Her reps use Claude for drafting, and she wants to know whether it can also help them find prospects and decide whom to contact.

The ZoomInfo plugin, listed in the Claude plugin marketplace on claude.com, covers that work. With it, Claude can search companies and contacts, enrich leads, find lookalikes, and return AI-ranked contact recommendations. Enrichment adds company facts and verified contact details to a company or contact, and a lookalike is a company or contact similar to one already named.

Pre-built skills also come with the plugin. They chain multiple ZoomInfo tools into complete B2B (business-to-business) sales workflows, so one request from a rep can run several tools. Priya can install it from the listing's "Add to Claude" link, and using it requires a ZoomInfo account.